**`resumption-2026-10-08` beta in the Anthropic Python SDK**

`resumption-2026-10-08` is the beta value for resumption, which version 2.25.0 of the Anthropic Python SDK added on 2026-12-22. A caller that sends this beta and enables `resumption` can continue a response that stopped at a limit. The release also brought server timeouts, where `server_timeout_minutes` sets how long the server works on a request. Two more additions shipped in 2.25.0: a middleware named `BetaAutoResumeMiddleware`, and the ability for threads to resume a turn from its token.